**Monitoring batch progress in a browser or from code**

Someone who kicked off a large evaluation run with the Claude Message Batches API can follow it in either of two places. In a browser, the Console shows batch state at https://platform.claude.com/workspaces/default/messages/batches. From a script or service, the state is available through an API call that takes the batch's ID. That call is the retrieval endpoint, `messages/batches/retrieve`, which the Anthropic Python SDK exposes as `client.messages.batches.retrieve(batch_id)`.